**Q: New to this. In Claude for Government setup, how do I pick which Claude apps our staff are allowed into? And do I have to decide right now?**

Use the **Products** step of the setup wizard. It sets which Claude products your members can sign in to, such as Claude Desktop, Claude Code, and Claude for Microsoft 365. The step is optional, so you aren't forced to complete it during setup.

Where you find it depends on how many active organizations your Claude for Government tenant has. With one, **Products** is part of the tenant setup wizard. With more than one, each organization's owner completes it in their own organization setup wizard.